**Skill name collisions in the library marketplace**

Suppose a Plugin sits in a Claude Enterprise organization's library marketplace, and its next version adds a skill. If an organization skill that the Plugins API does not list already has that name, the upload to `POST /v1/organizations/plugins/{plugin_id}/versions` (Create Plugin Version) is refused. The response has status 409, names the clashing skill in `details.skill_name`, and sets `error_code` to `skill_name_taken`. Claude Platform (Claude Console) organizations and organizations with HIPAA readiness enabled do not have the Plugins API, which is exclusive to Claude Enterprise.